**Q: We're evaluating Claude in Microsoft Foundry. Which whole APIs or products would we lose?**

Most Claude features work on Foundry, but these six do not:

- Admin API
- Advisor tool
- Claude Managed Agents
- Compliance API
- Models API
- Message Batches API

The gap covers Foundry as a whole, so it makes no difference whether your deployment is hosted on Azure or hosted on Anthropic, the two hosting options. Code built on the Message Batches API, for instance, has no Foundry support under either one.

Server-side fallback, Signing in with Claude and the user profile endpoints are unsupported too, and Azure-hosted deployments lack some further features. For any given feature, the **Availability** section of its page shows whether Foundry supports it and under which hosting option.